**We disabled our customer-managed encryption key. What does the Compliance API do when someone reads local session transcripts now?**

The messages endpoint for local sessions (sessions run on users' machines) answers with a 503 for every page that holds content the key cannot decrypt. That endpoint is:

```text
GET /v1/compliance/apps/sessions/local/{session_id}/messages
```

The error has type `overloaded_error` and the message "Captured content is temporarily unavailable. Try again shortly." Disabling the key is one trigger. Revoking it, destroying it, or the key being unreachable produces the same response.

Despite the wording "try again shortly", backoff won't fix this case. In an organization that uses customer-managed encryption keys, the error continues for as long as the key cannot be used.